**Allowlisting a sender can hand over tool approval**

Before adding someone to a Claude Code channel's sender allowlist, check whether you want that person approving or denying tool use in your session. On some channels, being able to reply carries that power, because the same allowlist that admits a sender's messages also controls who can answer forwarded permission prompts. Keep the list to people you'd trust to make those decisions. This applies when the channel, a research preview MCP server that pushes events into your session, declares the capability named permission relay.